The marketing-campaigns skill in anthropics/commerce-agents describes what Claude should do after a staged campaign change is applied. Claude is to say where the send now sits in the host's campaign system. The send date and the spend are that system's to carry out, not the merchant agent's, even once the change has been applied.